An enablement lead at a software reseller tried Anthropic's sales add-on for Claude a while ago and set it aside because it didn't help with renewals or with deciding who should own new leads. Her director asks whether it is worth another look.

Version 2.0 of the Sales plugin, in Anthropic's GitHub repository anthropics/knowledge-work-plugins, changed its size considerably: it went from 9 skills to 36. A skill here is a task-specific capability that runs when a request matches it or when it is called by name. The new skills cover deal reviews, close plans, stakeholder maps, renewals, customer health, lead routing, CRM updates, meeting booking, inbox sweeps and team pipeline views. Both gaps she remembered, renewals and lead routing, are on that list, so her earlier assessment no longer describes the plugin.